**Q: Where do token counts show up when streaming Claude?**

Look at the `message_delta` event. In a Claude API stream, that event carries message-level updates, namely the `stop_reason` and the usage information, so it is the one to read when you track token usage during streaming. On the wire it looks like this:

```
event: message_delta
data: {"type":"message_delta","delta":{"stop_reason":"end_turn"},"usage":{"output_tokens":12}}
```

Here `usage.output_tokens` reports 12 output tokens. In a simple text response, `message_delta` comes after the content block has closed and just before `message_stop`. Users of the Anthropic TypeScript SDK have a second route as well: after `const finalMessage = await stream.finalMessage()`, on a stream from `client.messages.stream()`, the count is available as `finalMessage.usage.output_tokens`.